**Setting up a recurring Claude Code job from the terminal or browser**

To set up a recurring cloud job without leaving your terminal, type a plain-language description after a slash command in Claude Code:

```
/schedule daily dependency audit at 9am
```

If you prefer a browser, the page at claude.ai/code/routines asks for a name, the instructions Claude follows in every session, a repository and a trigger. Both the `/schedule` command and the web page create a cloud scheduled task, the research-preview Claude Code feature that was previously called a routine and that runs on Anthropic's infrastructure.